**Q: I assumed fast mode would apply on its own in my TypeScript Agent SDK session, but the result shows `sdk_opt_in_required`. How do I fix it?**

That value of `fast_mode_disabled_reason` means that the session has not opted in to fast mode. You can opt in by passing `fastMode: true` in the `settings` option:

```typescript
import { query } from "@anthropic-ai/claude-agent-sdk";

for await (const message of query({
  prompt: "Hello",
  options: { settings: { fastMode: true } },
})) {
  console.log(message);
}
```

The alternative is to pass `fastMode: true` through `applyFlagSettings()`. Opting in addresses this one check; other codes, such as `free` or `preference`, name separate checks that can block fast mode. The reason field requires Claude Code v2.1.219 or later.